**Q: Is AI Fluency for Scientists all theory, or will I have something usable once I finish?**

You build three working things during this Claude Academy course, which is in beta. The first is a workspace where Claude already knows your research, so you can stop explaining it. The second is an agent, meaning an AI to which you hand a whole workflow; this one finds the new papers in your field and reports to you every week. The third is a five-task benchmark, a repeatable test made of tasks you care about, which shows whether a new model is better at your work. Most lessons are hands-on exercises in Claude.